**No server-side fallback here. How do I let Opus 4.8 pick up where a blocked Fable 5 stream stopped?**

*My plan was to paste the partial text in as a finished assistant turn and go from there.*

Skip that plan and use the prefill grant. When Claude Fable 5 is blocked while streaming output, `stop_details` includes `fallback_has_prefill_claim: true` alongside the `fallback_credit_token`. The grant lets your following Opus 4.8 request append the partial output as an assistant prefill and continue from where Fable stopped, something Opus 4.8 requests normally don't allow.

Rely on that grant rather than presenting the fragment as a completed assistant turn. Also omit any `thinking`, `tool_use` or other blocks from before the fallback: a truncated `tool_use` block is unparseable JSON, and another model's thinking blocks break the next call.